Cyera's livestreaming sessions totaled 18 hours and were open for employees to join whenever they liked. During them, the hosts sat and worked through problems while people used Claude live. Joe Tustin, the AI security company's Principal Technologist for Applied AI, said participants reached an "aha moment," and he gave the example of someone realizing they were now prepped for their next call, a big one.